Checking how large a prompt is before making the actual request takes one call in the Anthropic Python SDK. Supply the model name and the messages, then look at the returned input token count. In Anthropic's example, the lone user message "Hello, world" comes to `10` with `claude-opus-5-6`. The call is `client.messages.count_tokens()`, and the number sits in `input_tokens`.

```python
from anthropic import Anthropic

client = Anthropic()

prompt = [{"role": "user", "content": "Hello, world"}]
count = client.messages.count_tokens(model="claude-opus-5-6", messages=prompt)
print(count.input_tokens)  # 10
```